"How does the service know which of our Claude workspaces this call is for?" asks a developer wiring up a newsletter-drafting tool for a small publisher. He has been searching his message-creation code for somewhere to name the destination.

On Claude Platform on AWS, Anthropic's own service reached through AWS infrastructure, the workspace ID does that job: it routes requests to your Claude workspace. It is client configuration, supplied through the `ANTHROPIC_AWS_WORKSPACE_ID` environment variable or a constructor argument, and it is required, with no default. His tool is in Ruby, where the argument is `workspace_id`:

```ruby
client = Anthropic::AWSClient.new(aws_region: "...", workspace_id: "...")
```

The class name has `AWS` in capitals; `AwsClient` raises a `NameError`. Leaving the ID out makes construction throw. A wrong ID is one of the things to check when the server answers with a 403.